**Q: Security-minded dev here. What stops a Claude Managed Agents agent from building a URL with session data in it and calling `web_fetch` on it?**

A rule introduced on October 7, 2026 reduces that risk of data exfiltration. Since that date, the `web_fetch` tool in Claude Managed Agents has fetched only URLs that already appeared in the session. Qualifying places include the text of a user message, a `web_search` result, and a page that `web_fetch` returned earlier. A URL that exists only in Claude's own output doesn't count.

When you want the agent to read a particular page, hand it the address yourself: include the URL in the text of a `user.message` event, and the agent can then fetch it.